**Destroying the Claude Tag workspace resource in Terraform**

*Q: If I destroy `anthropic_beta_claude_tag_slack_workspace`, do we lose the workspace's Claude config?*

You keep it. Destroying that resource in Anthropic's Terraform provider leaves the Slack workspace in place along with its Claude Tag settings. A destroy therefore isn't a way to reset the workspace's settings or to turn Claude off.

Channel resources behave differently, so don't carry the expectation over. Destroying an `anthropic_beta_claude_tag_slack_channel` resource removes the channel from Claude Tag and deletes its settings, sessions and memory, with no way to undo it. Both resources run on the Claude Tag API, a beta limited to Claude Enterprise organizations.